# Meeting minutes: planning a slide-deck agent

**Topic:** giving a Claude Managed Agents agent the skills it needs to produce presentations. Skills are reusable file-based resources that supply an agent with domain expertise.

**1. Which skill.** The group considered writing its own PowerPoint skill. It was pointed out that Anthropic ships pre-built skills for common document tasks: `pptx` for PowerPoint, `xlsx` for Excel, `docx` for Word and `pdf` for PDF. These exist in every workspace and need no upload, unlike a custom skill. *Decision:* use `pptx`.

**2. How many skills.** One attendee proposed attaching all four in case they prove useful. The objection was that every skill places instructions and metadata in the session's context window at a modest cost, and that the sandbox starts more slowly as more skills are mounted. *Decision:* attach only what the slide task requires.

**3. Delivery route.** Skills can be attached through the agent's `skills` array or loaded from a GitHub repository mounted on the session. Amazon Bedrock follows neither the Skills API nor the GitHub route, because agents there get skills from folders. *Decision:* build on the Claude API with the `skills` array, and revisit the setup if the agent ever moves to Bedrock.

**4. Feature status, recorded for reference.** Skills in Managed Agents are in beta with the header `managed-agents-2026-04-01`. They are offered on the Claude API, Amazon Bedrock, Claude Platform on AWS, and Claude Models on Google Cloud (Anthropic managed). Zero data retention (ZDR) eligibility does not apply, apart from self-hosted Managed Agents under Legacy ZDR. Because sessions are stateful resources, transcripts remain until someone deletes them.

**Action item:** create the agent with the entry `{"type": "anthropic", "skill_id": "pptx"}`.